A teacher building a quiz-results panel for chat has two needs. Colleagues want to save the results as a file, and the panel's height should follow a table that gets longer as rows are added.

The `App` class from `@modelcontextprotocol/ext-apps` handles both, as listed in the `build-mcp-app` skill of the `mcp-server-dev` plugin. His panel is an MCP app widget, an interactive page rendered in an iframe by the chat host. For saving, `app.downloadFile({name, mimeType, content})` goes from widget to host and performs a host-mediated download, with `content` given as base64. For the height, he passes `{autoResize: true}` as the third constructor argument, in the form `new App(info, caps, {autoResize: true})`, so the iframe height tracks the rendered content.

```js
const app = new App({ name: "ContactPicker", version: "1.0.0" }, {}, { autoResize: true });
```